With the Compliance API off, plugin reads fail for some keys in a Claude Enterprise organization. Consider a key whose only Plugins API read scope is `read:compliance_org_data`, so it holds no `read:plugins` and no `read:org_audit`. Its call to `GET /v1/organizations/plugins` is answered with `400` during that time. A key that has no organization of its own sees a different result: all of its requests come back as `404`.